**Lab notebook: an afternoon measuring preserved-thinking breaks**

Goal: learn whether our agent edits history that Claude's `thinking` blocks are bound to. The tools are two scripts from the `/claude-api preserved-thinking-migration` workflow, `prefix_diff.py` and `drop_block_probe.py`.

**14:00.** Ran `prefix_diff.py` over consecutive captured requests. This is the detector: it needs nothing except what our harness sent, so the shape of the response cannot affect it. It found an edit in one conversation. The API offers three surfaces to confirm and explain such a finding. From most to least reliable, they are the `input_transformations` array, a diagnosis header, and the 400 text in `error` mode.

**14:30.** Replayed the captures on the Messages API with the probe, which sends the `thinking-binding-controls-2026-08-01` beta header. The break was confirmed, and a "why:" line showed `pattern` (the edit's shape, in the vocabulary of `prefix_diff.py`) and `changed_validated` (the first changed path). Both are hints from the `anthropic-thinking-prefix-mismatch` response header. Anthropic has not published that header, only some responses carry it, and it may change or stop without notice. We will read it when present and build nothing on it.

**15:00.** Repeated with `--stream`. The same break appeared with no "why:" line, since the header can be missed on streamed responses. A partner cloud's proxy is not guaranteed to forward it either. A missing header means no diagnosis, never no break.

**15:40.** A replay over a second network route returned a `thinking_mismatch_allowed` entry. The probe always sets `prefix_mismatch_behavior`, and requests with that field never get this type, so the probe concludes that the field was stripped on the way. The turn was not evaluated and the run is inconclusive. No `WARN` appeared, which is how the probe marks a `reason` it doesn't know.